A bakery owner lets Claude sort her mail and worries about the messages she no longer sees. If her flour supplier's invoice gets passed along for processing, how will she know it did not vanish?

The inbox-manager skill in Anthropic's Small Business plugin tells Claude to give every handoff its own line in the digest, the summary that the owner reads after triage. A handoff is an email passed to another skill in the plugin, such as a bill sent to `ap-processor`.

The skill's stated reason concerns trust: an item that disappears into another skill without being mentioned reads to the owner as a lost email, and "one of those undoes a week of trust." In the skill's worked example for Okonkwo Mechanical, three handoffs from Ray's Tuesday triage appear in the digest under "handed off," with one line each.